Consensus comes first when a transport solution moves out of the Model Context Protocol (MCP) Transports Working Group. The group agrees on the solution under its own decision-making process, and the solution then goes to the Core Maintainers, whose approval is required for both additive and breaking specification changes. The form it takes at that point is an SEP, submitted through the SEP process.